Ingrid does IT support for a legal team and has three tickets open. One is from a lawyer who handles lawsuits, one from regulatory counsel, and one from the person who leads AI governance. All three ask which plugin is meant for them.

Claude for Legal, Anthropic's set of practice-area plugins in the repository anthropics/claude-for-legal, has one for each, listed in its QUICKSTART.md with a first command. Litigators, whether in-house or at a firm, install `litigation-legal` and start with `/litigation-legal:matter-intake`. Regulatory and compliance counsel install `regulatory-legal` and start with `/regulatory-legal:reg-feed-watcher`. AI governance leads install `ai-governance-legal` and start with `/ai-governance-legal:use-case-triage`.

Ingrid adds to each reply that Claude Code needs a restart after installation and that `/<plugin>:cold-start-interview` must be run before any other command.